Over a fishing vessel's slow satellite link, every extra exchange with the Claude API is noticeable. The crew's logbook agent on `claude-sonnet-5-5` fills in a harbour's web form, and its executor sends a picture after each click.

The browser use tool (`browser_toolset_20260801`) doesn't require that. Claude Sonnet 5.5 typically closes a batch, meaning several calls in one turn, with an observation call: `screenshot`, `read_page` or `get_page_text`. Earlier actions can be answered with brief text.

The application can also volunteer an observation and save a round trip. It adds a fresh screenshot or accessibility tree as an extra content block on the batch's last result. Tab management is the exception: a `new_tab`, `switch_tab`, `close_tab` or `list_tabs` result must be exactly one `browser_state` block. If the batch ends with one of those, the extra block goes on the last result that isn't a tab-management call.